**I assumed my project's `denyRead` list replaces the one in my user settings, and that a listed path is always unreadable. Is that how Claude Code works?**

Neither assumption holds. Claude Code combines `sandbox.filesystem.denyRead` entries (paths that sandboxed commands may not read) from every settings scope the session loads, so your project list adds to your user list.

A listed path can also stay readable. With `sandbox.filesystem.disabled` set to `true`, which skips filesystem isolation, Claude Code doesn't enforce `denyRead` entries at all. On Linux and WSL2 there is a second exception: your working directory, and any path you have granted write access to, remains readable even when it is the denied path itself or sits inside it.